**What makes a slide element an arrow, a chevron, a box or a line**

A straight connector, a picture, a chevron and a down arrow differ in outline, and the Pitch Agent plugin's pitch-deck skill (anthropics/financial-services) writes that difference as one attribute value in its PowerPoint XML patterns. The connector gets `line`, the down arrow gets `downArrow`, and the chevron gets `chevron`. The value `rect` serves three cases: plain rectangles, text boxes and pictures.

```xml
<a:prstGeom prst="downArrow">
  <a:avLst/>
</a:prstGeom>
```

As the example shows, the value goes in the `prst` attribute of the element `<a:prstGeom>`, which encloses `<a:avLst/>`.